**Q: Where does Claude Code keep its own notification setting? I've only found the bell option in my terminal app.**

Run the `/config` command in Claude Code and go to notifications, where you can set Claude Code's own notification channel:

```
/config
```

The bell option you found belongs to your terminal application. It matters in screen reader mode (Claude Code version 2.1.181 or later), which plays the terminal's alert sound when Claude finishes a reply, when a permission prompt appears, and when a long-running tool finishes. Some terminals keep that alert sound off by default, so check the terminal's bell setting if you hear nothing.